The Better Stack plugin for Claude links Claude to a user's data in Better Stack Uptime and Better Stack Telemetry. According to its listing in the Claude plugin marketplace, the connected agent can do four kinds of work: query logs and metrics, build dashboards, manage uptime monitors, and respond to incidents. The listing says that all of this happens in natural language.